A developer automating an old invoicing program notices that every click Claude requests lands a little up and to the left of the button. The error always points the same way, so she has been adding a fixed number of pixels by hand.

With Claude's computer use tool, a consistent offset usually means missing coordinate scaling. Claude returns coordinates in the pixel space of the screenshots the application sends it. If those screenshots were resized and the coordinates are applied directly to a display of a different size, clicks drift. The fix is to multiply each coordinate by the ratio of screen size to screenshot size before clicking. In this Python helper, `scale` is the factor used to shrink the screenshot:

```python
def execute_click(x, y):
    screen_x = x / scale
    screen_y = y / scale
    perform_click(screen_x, screen_y)
```

On macOS Retina displays, she also has to account for the 2x device pixel ratio.